The Claude Enterprise security center is view-only. It shows how an organization's Claude settings compare with Anthropic's recommended configuration, but it doesn't change any of those settings. To change one, go to that setting's own page in Organization settings; the security center shows where to change the setting for each control.